RingCentral Chat, a Beta plugin in the Claude marketplace that links Claude to RingCentral Team Chat, is designed for both individuals and teams. Its listing names three things these users want AI to help with: automating administrative chat tasks, catching up on fast-moving discussions, and collaborating efficiently inside RingCentral Team Chat.